Lena's platform team maintains a Docker image containing every compiler and command-line tool its engineers use. She wants Claude Code cloud sessions to boot from it and is hunting for the field where she would enter the image name.

In an Anthropic-hosted cloud environment, the base image can't be replaced entirely, but she has two ways to get her tooling in. The first is a setup script, which runs before Claude Code launches and installs what she needs on top of the provided image. She configures it in the environment dialog at claude.ai/code. The second is to run her own image as a container next to Claude using `docker compose`.

Environment caching keeps pulled images on disk but not running processes, so a `docker compose up` stack must be started per session, by asking Claude or with a SessionStart hook.